A field-inspection app streams Claude's reports over unreliable site Wi-Fi using the Python Claude SDK. Its code catches `anthropic.APIError`, yet it still crashes when the network cuts out halfway through an answer.

`APIError` is broad: it covers error responses, stream error events, client timeouts and connection failures before a response. It does not cover a dropped stream. A connection that drops or stalls mid-stream needs `httpx2.TransportError`, from `httpx2`, the SDK's HTTP library.

```python
try:
    ...  # send the request and read the stream
except anthropic.APITimeoutError:
    ...  # the SDK stopped waiting
except anthropic.APIConnectionError:
    ...  # failed before a response arrived
except anthropic.APIError:
    ...  # remaining SDK errors
except httpx2.TransportError:
    ...  # dropped or stalled mid-stream
```

`APITimeoutError` comes first because `APIConnectionError` catches every connection failure before a response arrives, client timeouts included.